Suppose an engineer wants to tidy up objects or store unrelated files in the bucket that a Claude workspace uses for its safety data. Neither action is allowed: existing contents stay untouched, and other files belong elsewhere. A single exception exists when the bucket receives Safety Cases, in which case the team can write its response files there. This rule governs customer-owned storage in the beta Enterprise Frontier Safeguards (EFS) offering.